A Zoom RTMS media connection can be kicked out by a second connection when the webhook response is slow. If the server is late to acknowledge the webhook that announces the stream, Zoom sends it again, and the retry creates a new connection that displaces the original one. The RTMS lifecycle guide in the partner-built Zoom plugin for Claude avoids this by returning HTTP 200 at once, ahead of all other work on the `rtms_started` event. In its example, the first line of the handler is:

```javascript
res.status(200).send();  // FIRST!
```